Claude Skills define processes that Claude executes, and typical examples include process guidelines (such as brand or legal guidelines), blog drafting and PDF creation. These come from both categories of Skill. PDF creation is among the document capabilities in Anthropic Skills, which Anthropic builds and maintains. Applying a company's brand guidelines to presentations is the kind of job for a custom Skill, one that a user or their organization creates for a specialized workflow.